**Claude Code release timeline: selected changes from 2.1.176 to 2.1.185**

**2.1.176.** Claude Code began generating session titles in the language of the conversation, with the `language` setting available to pin one language. The `footerLinksRegexes` setting arrived, adding regex-matched link badges to the footer row through user or managed settings. For Amazon Bedrock users, credentials obtained from `awsCredentialExport` became cached until their `Expiration` rather than for a fixed 1 hour.

**2.1.178.** Agent teams lost the `TeamCreate` and `TeamDelete` tools. When `CLAUDE_CODE_EXPERIMENTAL_AGENT_TEAMS=1` is set, each session has a single implicit team, and the Agent tool's `name` parameter spawns teammates with no setup step; `team_name` is accepted but ignored. Skills in nested `.claude/skills` directories started loading during work on files there, shown as `<dir>:<name>` on a name clash so that both remain usable. Among nested `.claude/` directories, the agent, workflow or output style nearest the working directory wins a collision, and project-scope workflow saves go to the closest existing `.claude/workflows/`.

**2.1.181.** The bundled Bun runtime moved to 1.4. Long paragraphs began to stream line by line without waiting for the first line break. An API connection that drops in the middle of thinking now retries automatically, replacing the message "Connection closed while thinking".

**2.1.185.** The hint for a stalled stream was reworded from "No response from API · Retrying in …" to "Waiting for API response · will retry in …". It now appears after 20 seconds of silence, up from 10.